A buyer answers a quote with a lower number, and the account manager worries that responding means sending the part model back through engineering. In the quote-build skill of the Claude for Manufacturing plugin it does not. A price counter re-derives from the stored operation record, and it never reopens CAD.

The operation record is kept with the quote so that revisions can re-derive from it. For each operation it already holds the part and revision priced to, the work center and machine class, and setup and run as low, expected and high with units. It also lists the quantity breaks they were priced at, every source cited, and the geometry estimate's `document_ref` and approval state. The account manager's response is worked out from those recorded values.